**Exercise with solution: routing customers through an EFS onboarding service**

*Problem.* You maintain the onboarding service of a platform offering Enterprise Frontier Safeguards (EFS, beta) on Claude Models on Google Cloud (Google managed). Each end customer is represented by a user profile. (a) Name the situations that the standard flow does not cover. (b) Example Co is new and buys API access from you. Write its profile creation call in the Python SDK. (c) What changes if a customer already has a profile? (d) Which credential sets a customer's own bucket?

*Solution.*

(a) There are five: an existing user profile, a customer buying API access from you, a customer serving Claude to its own customers (follow the customer eligibility rules), a customer needing its own bucket, and a product whose users can't prompt the model (follow the rules for those products).

(b) Set `access_type` to `passthrough`. The call also takes the eligibility list's ID and your default workspace's ID.

```python
client = anthropic.Anthropic()

profile = client.beta.user_profiles.create(
    name="Example Co",
    access_type="passthrough",
    policy_attestations={
        "efs_edc_20261119": {
            "type": "list",
            "eligibility_list_id": "elst_011CZkZEw1jJdr7oATSiWoB2",
        },
    },
    workspace_id="wrkspc_01JwQvzr7rXLA5AGx3HKfFUJ",
    betas=["platform-efs-attestation-2026-11-05"],
)
```

A Java or PHP service would write `accessType`, and a C# or Go service would write `AccessType`.

(c) Skip creation and mark the profile it already has as eligible.

(d) The bucket is set through the data controls API, in beta, using an access token from a user or service account that has the admin role in your Anthropic organization. Should those calls return a 404 error, ask your Anthropic account team.